**Our agent's tool logic lives in an AWS Lambda function, not an MCP server. Can it still sit behind the gateway, and how would its tools show up?**

Yes. In Claude Managed Agents on Amazon Bedrock (beta), agents receive MCP tools from an AgentCore Gateway, and whatever you place behind that gateway is called a target. An AWS Lambda function is one example of a target, and your own MCP server is another.

The name of the target becomes the prefix on every tool that the target provides. The gateway joins the two parts with three underscores, as `<target>___<tool>`. If the target is named `tickets`, each of its tool names starts with `tickets___`, so `search_tickets` appears as `tickets___search_tickets`. That full, prefixed name is the one to use in the MCP toolset's `configs` entries.